**If I warm the cache at deploy, it stays warm, right?**

It doesn't stay warm indefinitely. An entry written by a `max_tokens: 0` pre-warm on the Claude API is subject to the cache TTL (time to live). To keep it available through idle periods, re-warm at least every 5 minutes with the default cache, or choose the 1-hour TTL with `ttl: "1h"` and re-warm less often.

Scheduled re-warming is only needed when gaps in your traffic exceed the TTL. Real requests arriving more often than every 5 minutes keep the entry warm themselves, and an extra interval job adds nothing useful. Bursty workloads with long quiet stretches are the case for re-warming just under the TTL or switching to one hour.